Months into a documentation overhaul, a technical writer is asked why the install guide was split in two. He remembers discussing it with his AI assistant but cannot reconstruct the reasoning, and the takeaways from that week's meeting are just as hard to find.

Saga — Project Tracker for AI Agents, a Claude marketplace plugin, has two places for this kind of record. Comments are threaded discussions attached to tasks, intended as decision trails; `comment_add` writes one and `comment_list` lists them. The notes system holds decisions, context, meeting notes and blockers, and its tools include `note_save` and `note_list`. Had the writer been using Saga, the back-and-forth about splitting the guide could have gone into comments on that task, and the meeting takeaways into a note. Both would be kept in the project's SQLite database across sessions.